**Reducing selection ambiguity among related Managed Agents tools**

A smaller set of more capable custom tools leaves Claude less ambiguity when choosing a tool and is simpler to navigate. For that reason, the recommended practice in Claude Managed Agents (beta) is to fold related operations together when you define your own tools. Pull request operations illustrate it: `create_pr`, `review_pr`, and `merge_pr` become one tool, and the specific operation is passed through a parameter called `action`.